Once a learner enters the embedded meeting on a corporate training portal, the portal's developer wants to fetch the list of participants and confirm which account the learner joined as. The portal runs Client View, the full-page meeting interface of the Zoom Meeting SDK for Web, controlled through the global `ZoomMtg` object.

The Client View skill in the partner-built Zoom plugin (anthropics/knowledge-work-plugins) shows two post-join operations, placed inside the `success` callback of the `ZoomMtg.join()` payload so they run after joining succeeds. `ZoomMtg.getAttendeeslist({})` requests the attendees; note the lowercase l in `list`. `ZoomMtg.getCurrentUser()` takes its own `success` callback, where the user is found at `res.result.currentUser`:

```javascript
success: (res) => {
  console.log('Joined meeting');
  ZoomMtg.getAttendeeslist({});
  ZoomMtg.getCurrentUser({
    success: (res) => console.log('Current user:', res.result.currentUser)
  });
}
```